The launch checklist for an airline loyalty program's new ticket router has two blanks: minimum accuracy and acceptable cost. The developer sorts member messages with `claude-haiku-5-5` on the Claude API and wants sensible starting figures.

Anthropic gives two example thresholds for a Claude ticket-routing classifier. Accuracy is 95 percent, out of 100 tests. Cost per classification is a 50 percent reduction on average, across 100 tests, from the current routing method. Both are examples, so the program still has to establish its own.

To check accuracy, compare each predicted intent (the request category) with the known one. For cost, keep the token usage. In Python, with `message` as the API response and `intent` parsed from it:

```python
usage = message.usage
correct = actual_intent.strip() == intent.strip()
```

Cost is then calculated from the input and output tokens used.